**Q: What do I need in place before I can use Zoom WebSockets?**

The `setup-zoom-websockets` skill in the Zoom plugin for Claude lists three prerequisites:

- A Server-to-Server (S2S) OAuth app in the Zoom Marketplace.
- The Account ID, Client ID and Client Secret, which you copy from that app.
- A WebSocket subscription with events enabled.

The skill also points to two other resources. For complete authentication flows with S2S OAuth, it sends you to the zoom-oauth skill. For troubleshooting, it recommends the 5-Minute Runbook (`RUNBOOK.md`), which is meant to be used before deep debugging.